# Choosing a key to control MCP tool approvals in Code sessions

Administrators of Claude Desktop on 3P have three ways to shape MCP tool approvals in Code sessions.

**To stop users from saving approvals**, set `mcpPersistentAlwaysAllowEnabled` to `false`. The prompt then offers **Allow for this session** where **Always allow** would be, and nothing is written to Claude Code's settings files. The key does not clean up: hooks, and allow rules already in those files, go on allowing a tool until someone removes them. The one exception is the built-in Microsoft 365 connector's write tools, for which Claude Desktop ignores rules that users saved, although a hook can still allow them.

**To target write tools**, know the limits of `mcpWriteToolsAlwaysAllowEnabled`. In local Code sessions it leaves most tools alone, and it reaches the Microsoft 365 write tools there in Claude Desktop 20.12914.0 or later.

On SSH hosts, either key set to `false` means that Claude Desktop neither keeps nor uses saved **Always allow** approvals. From 20.12914.0, the write-tools key spares tools that the server marks read-only, and `mcpPersistentAlwaysAllowEnabled` set to `false` still covers all tools.

**To decide tool by tool**, use `toolPolicy` on a `managedMcpServers` entry. The values become Claude Code managed policy against `mcp__<server>__<tool>` names:

| `toolPolicy` | Result |
| - | - |
| `blocked` | A `permissions.deny` rule |
| `ask` | A `permissions.ask` rule |
| `allow` | No pre-approval in local Code sessions or those on an SSH host |

A separately deployed Claude Code policy can replace these rules. Listing at least one entry that isn't `policy-only` also sets `strictPluginOnlyCustomization` to `["mcp"]`.